**Q: DELETE on a repo-synced Plugin gives me a 400. Why?**

The Delete Plugin endpoint of the Claude Plugins API, `DELETE /v1/organizations/plugins/{plugin_id}`, only deletes Plugins that are in a `manual` marketplace. Yours is synchronized from a repository, and for that kind of Plugin the endpoint responds with HTTP 400.

The fix happens outside the API call: take the Plugin out of the repository it is synchronized from, and that is how it gets removed. If you are scripting deletions across a Claude Enterprise organization (the only kind of organization where the Plugins API is available), send delete requests just for Plugins in `manual` marketplaces and handle the synchronized ones as repository changes.